# Design note: improving a Claude support ticket router through the prompt

**Problem.** A support team uses Claude to send each incoming ticket to the right destination. Clear tickets are routed well, but unusual ones are not. The team is weighing whether to retrain a model or to change the prompt.

**Decision.** Change the prompt, adding domain context and examples. The reasoning draws on answers recorded in the evaluation of the Claude Cookbook's retrieval augmented generation (RAG) guide, published July 2, 2024, whose recorded run used Claude 3 Haiku to generate answers and Claude 3.5 Sonnet to grade them against reference answers.

**Why prompting rather than fine-tuning.** Fine-tuning retrains a model, while prompt engineering changes the text sent to it. A reference answer in the guide names a key advantage of the second approach: supplying domain-specific context in the prompt adapts the model to a domain with no retraining. For this router, that context describes the team's own support business.

**Why examples.** Another reference answer states that examples in a prompt reduce misinterpretation of instructions and lead to more accurate outputs from Claude. Sample tickets paired with their intended routing therefore accompany the written instructions.

**Which examples.** An answer that the judge accepted held that showing Claude edge cases improves its routing of support tickets, and it named four kinds:

1. Implicit requests
2. Emotional prioritization
3. Intent versus routing
4. Issue prioritization

The four categories came from the generated answer, which went into more detail than the reference. The reference made the general point that edge-case examples improve routing. The team will include at least one sample ticket of each kind in the prompt.